**Q: User IDs are numbers in most of the Zoom Video SDK for Web events I've handled, so I assumed a subsession invite also gives me a numeric ID, and nothing else. True?**

No. The event in question is `subsession-invite-to-join`, which fires when the user is invited to join a subsession. Its payload identifies the subsession with `subsessionId`, and that field is a string, not a number. The payload also carries a second field, `subsessionName`, which is a string too, so your handler receives the subsession's name along with its ID.

```typescript
client.on('subsession-invite-to-join', (payload: {
  subsessionId: string;
  subsessionName: string;
}) => {});
```